**Q: I'm new to these tools and assumed fal Agent only makes still pictures. Is that the case?**

Images are only one of four output types. fal says that fal Agent, its creative agent powered by Claude, can create images, videos, audio, and 3D content. The capability appears in fal's Claude Marketplace listing under the heading "Generate creative assets," and the listing says that the content is made using leading generative models. Those four formats match the scope of the fal platform that the agent is built on, which covers AI image, video, audio, and 3D applications.